`test-fixtures/corpus/threads/INC-2019.md` is a file in Anthropic's oncall-kit repository on GitHub, a reference kit for putting Claude in a team's incident channel. Its heading labels it "FICTIONAL — test fixture". The file holds an invented incident thread: a bot posts that the `mq-stall` alert is firing, and an on-call engineer takes it, looks into it, states a root cause, applies a fix and marks the incident resolved. The names, dates and incident details in it are sample data and describe no real event.